Clay, an AI-powered sales outreach platform, lets its users choose which AI model they prefer, and it added Claude models because its community of AI enthusiasts asked for them. In Anthropic's case study, Software Engineer Adam Eldefrawy said, "Users were begging us to implement Claude." Yash Tekriwal, Clay's Head of Education, added, "Hundreds of customers asked us when we were going to add the models."